**Auditing `docker-compose.yaml` before an MCP tunnel edit**

An operator of an MCP tunnel in Claude Enterprise wants to edit the config on a single Docker Compose host while members keep making calls. The no-gap method does that by starting a second Compose project from the same directory and stopping the first one afterward. It's permitted only when four conditions all hold, and one miss means deploying the change with a gap.

Two of the conditions can be read from `docker-compose.yaml`:

| Look for | Passes when |
|---|---|
| Services | Nothing is listed besides `setup`, `mcp-proxy` and `tunnel-client` |
| Settings | There is no `name`, `networks`, `ports`, `container_name` or named volume |

Suppose that a colleague added an internal MCP server as a fourth service in the file. The service rule now fails. If that server also uses the first project's Docker network, a third condition fails too: the second project gets its own network, so MCP servers must not use the first project's. Removing the extra service from the file doesn't settle the network question, which needs its own check.

The remaining condition isn't in the file at all. The tunnel has to be below its tunnel client limit.

With all four confirmed, the work begins with the change itself. Edit the files in `config/` if that hasn't been done yet. New images take a different entry point: start at the "Upgrade to a new release" procedure, which sets the images before sending you to the no-gap steps.

When any condition fails, create the proxy and tunnel client containers again in the existing project. The host then takes no new requests until open calls end and the new tunnel client connects.